**How to Find Fellow.ai and Add It to Claude**

Fellow.ai is offered through the Claude marketplace for people who want to query their meeting information from Claude. These steps cover finding the listing, checking what it claims and adding it.

1. **Open the listing.** The address is claude.com/marketplace/plugins/fellow-ai. The page is headed "Fellow.ai" and shows the tagline "Chat with your meetings to uncover actionable insights."

2. **Check the description against your need.** Fellow's listing says that it connects Claude to your meeting ecosystem. It names three things you can then do: search transcripts, pull key insights from summaries, and track action items. If your goal is to look through what was said in a meeting or to follow up on its action items, it falls within those stated uses.

3. **Review the tools.** The listing shows five of them: `search_meetings`, `get_meeting_transcript`, `get_meeting_summary`, `get_meeting_participants` and `get_action_items`.

4. **Select "Add to Claude."** This link appears on the listing itself and opens in a new tab.

5. **Ask in plain language.** The listing says that these tasks are handled with natural-language queries, so requests are written as ordinary questions. An illustrative request about action items would be "What action items came out of my meetings?" One about summaries would be "What are the key insights from this meeting's summary?"